Anthropic's "A guide to the anatomy of effective commerce agents," dated September 2, 2026, drew on a year of work building commerce agents with Claude. Over that year Anthropic had worked with retailers, marketplaces, and travel, entertainment and telecom providers. The guide reported that the agents were in production and that enterprise customers using them had seen larger carts and more efficient seller operations. It also said the agents shared a simple architecture: Claude in an agent loop, equipped with skills, tools and a strong eval suite.